**Q: I keep mixing up the two "must use a tool" settings in the Claude API. My app has `get_weather` and `search_database`. What does each setting do?**

With the first, Claude must call at least one tool, and either of yours satisfies it:

```json
{"type": "any"}
```

With the second, Claude must call the specific tool you name:

```json
{"type": "tool", "name": "get_weather"}
```

Both are values of the `tool_choice` parameter, and both count as forced tool use. Check your model before relying on either one. Claude Fable 5.2, Claude Mythos 5.2, Claude Fable 5.1, Claude Mythos 5.1, Claude Opus 5.6, Claude Opus 5.5, Claude Sonnet 5.6 and Claude Sonnet 5.5 all reject forced tool use and answer with a 400.